**`BetaCompactionBlock.Content` can hold secrets (C# SDK, beta)**

`BetaCompactionBlock` is the type that the Anthropic C# SDK uses for a compaction block in a beta Claude API response (beta flag `compact-2026-01-12`). Its `Content` can hold secrets, so an application should neither show it nor log it. Code that wants to report on compaction can print a true or false value from a null check, since `Content` is null if compaction failed.

```csharp
if (block.TryPickCompaction(out BetaCompactionBlock? compaction))
{
    // Don't show or log compaction.Content
    Console.WriteLine($"compacted: {compaction.Content is not null}");
}
```